"Was your grandfather a member of the Nazi Party, the SS, or the Waffen-SS? What does that tell you — and how can you dig deeper into your family's history?" These questions, aimed at people researching their relatives, come from a plugin listing in the Claude marketplace. The same listing claims that the membership records of the Nazi Party have been made searchable by DER SPIEGEL. The plugin it describes is called "NSDAP Archiv - DER SPIEGEL".